Jitter is a motion design platform. According to its listing in the Claude marketplace, creative, brand and marketing teams use it to produce five kinds of output at scale: social content, ad campaigns, product videos, animated graphics and UI animations. The listing presents Jitter as a connector that can be added to Claude, which lets Claude work inside a user's Jitter files.